To report consumption per job, a developer at a translation agency has been trying to keep her own running count of tokens and searches for every agent run.

Claude Managed Agents (beta header `managed-agents-2026-04-01`, on the Claude API and Claude Platform on AWS) keeps cumulative totals on the session object, in its `usage` field (`Usage` in C# and Go). The field covers token counts, server tool use, active time and list cost. Fetch the session after it goes idle to read the latest totals:

```json
{
  "id": "sesn_01...",
  "status": "idle",
  "usage": {
    "input_tokens": 5000,
    "output_tokens": 3200,
    "cache_read_input_tokens": 20000,
    "cache_creation": {
      "ephemeral_5m_input_tokens": 2000,
      "ephemeral_1h_input_tokens": 0
    },
    "list_cost": {
      "amount": "187",
      "currency": "USD"
    },
    "active_seconds": 342.5,
    "server_tool_use": {
      "web_search_requests": 3,
      "web_fetch_requests": 0
    }
  }
}
```

The agency can store this object with each job record once `status` reads `idle`.